**`mcp_toolset` and `mcp_server_name`**

`mcp_toolset` is the `type` of a `tools` entry that configures the tools coming from one MCP (Model Context Protocol) server for a Claude Managed Agents agent. Its `mcp_server_name` field is required, holds 1 to 255 characters, and must match a server name in the agent's `mcp_servers` array. In the example, a server named `tickets` has to be defined there. The Create Agent endpoint is in beta, so requests send `managed-agents-2026-04-01` in `anthropic-beta`.

```json
{"type": "mcp_toolset", "mcp_server_name": "tickets"}
```